Anyone who files an issue or opens a pull request against Anthropic's plugin for plant work may never get a reply. Contributions are not being accepted, no active maintenance or monitoring takes place, and the project comes AS IS with no warranty. These terms apply to Claude for Manufacturing, which Anthropic labels a reference implementation in the `claude-plugins-official` GitHub repository.